**Q: How do I see what a given role in my organization is allowed to do, through the Claude API?**

Call the List Compliance Role Permissions endpoint. It is a GET request scoped to one organization and one role:

```
GET /v1/compliance/organizations/{org_uuid}/roles/{role_id}/permissions
```

You put the organization's UUID and the role's ID into the path, and the response lists the permissions for that role. Each permission names an action and the resource that the action is permitted on. One request covers one role, so checking three roles means calling the endpoint for each of the three role IDs. The full URL starts with `https://api.anthropic.com`.